A graduate student named Wen is setting up search over her lab's reading notes. She knows which embedding model she wants but not its endpoint or how many dimensions its vectors have, and she dreads hunting for those values.

The GoodMem plugin for Claude, which provides memory infrastructure for AI agents, includes a built-in registry of 79 models: 29 embedders, 34 LLMs and 16 rerankers. Given a model identifier, the registry auto-infers the provider type, the endpoint and the dimensionality, meaning the length of the vectors. According to the plugin's marketplace listing, this reduces manual setup.

Wen only needs to name the model. One of the listing's example prompts does exactly that: "Create an embedder using OpenAI text-embedding-3-small". The identifier `text-embedding-3-small` is the kind of name from which the registry works out the remaining settings.